A developer who moves an unchanged prompt from an earlier Claude model to Claude Mythos Preview, or to a Claude 4.7 or later model, should expect its token count to rise by approximately 30 percent. Tokens are the units into which text is encoded for the model. The increase comes from the newer tokenizer that those models use.